**The `managed-settings.d/` directory in Claude Code**

`managed-settings.d/` is an optional directory that lets an organization split a file-based Claude Code managed policy into pieces. Managed settings are the settings an organization deploys to every developer's machine. The directory sits beside `managed-settings.json` in the same system directory: `/Library/Application Support/ClaudeCode/` on macOS, `/etc/claude-code/` on Linux and WSL, and `C:\Program Files\ClaudeCode\` on Windows. Each team that owns part of the policy places that part in its own file inside the directory, so the teams don't all edit one shared file.